Claude Code cloud sessions and cloud scheduled tasks can keep reaching GitHub after a Claude Enterprise organization applies the unified HIPAA configuration. Cloning and fetching continue through any github.com account that a developer connected earlier. Pushing is possible too, for non-public repositories in the organization's linked GitHub accounts that the Claude GitHub App can access. What stops is the ability to connect a github.com account, because applying the configuration switches off the built-in GitHub integration found at **Organization settings > Connectors**.